**Phase events for Claude Managed Agents workflows: do the enter and exit events have identical fields? Using C#.**

Almost. With dynamic workflows turned on in Claude Managed Agents (beta), `workflow_run.phase_started` is sent when a run enters one of its phases and `workflow_run.phase_ended` when it leaves one. Both name the run with `workflow_run_id` and the phase with `workflow_run_phase_id`. In C#, as in Go, those are `WorkflowRunID` and `WorkflowRunPhaseID`. The phase field is `workflowRunPhaseId` in Java and `workflowRunPhaseID` in PHP.

The exit event has one more field, `phase_started_id`. You'll read it as `PhaseStartedID` in C# and Go, `phaseStartedId` in Java and `phaseStartedID` in PHP.